Priya leads a three-person team that builds an internal search tool on Anthropic's API. She wants her own experiments to run under her name, while the nightly indexing job runs under an identity that is not a teammate's.

The Claude Console has a key type for each need. Anthropic announced in its changelog that Console users can now create two kinds of API keys tied to an account: personal keys and service account keys. A personal key acts as the person who created it, which fits Priya's experiments. A service account key acts as a service account, which fits the indexing job.

The changelog lists the account type for this change as API, so it applies to API accounts like Priya's. She creates both keys in the Claude Console.